`bundle_domain_deleted` is the `type` value in the response that confirms a Claude Tag domain entry has been deleted. A domain entry is a Bundle rule that allows or blocks Claude's network requests to the hosts it names. Alongside `type`, the response has a `bundle_domain_id` field containing the ID of the entry that was removed. The Claude Tag API that returns it is in beta and available to Claude Enterprise organizations only.

```json
{
  "type": "bundle_domain_deleted",
  "bundle_domain_id": "apr_01Tk7mWb4XcQ9dF2yLs8Vn3e"
}
```